# How to evaluate and obtain the Claude Enterprise plan

These steps take an organization from reviewing the Claude Enterprise plan to buying it.

1. **List the security features to review.** Enterprise builds on the Team plan with additions that include audit logs, System for Cross-domain Identity Management (SCIM), and custom data retention controls. Audit logs record key information in three areas: user actions, system events, and data access.

2. **Consider where inference happens.** US-only inference is another Enterprise security feature. It keeps the organization's inference, the processing by which Claude generates responses, inside the United States.

3. **Check HIPAA-readiness if it is relevant.** An organization that is eligible can turn on a HIPAA-ready configuration and accept a BAA (business associate agreement), and both actions are done from organization settings. The option is limited to eligible organizations.

4. **Choose a purchase route.** Enterprise is offered in two ways:
   - *Self-serve*: buy directly online at claude.ai/create/enterprise, with no sales involvement.
   - *Sales-assisted*: work with Anthropic's Sales team through claude.com/contact-sales to get advanced options and dedicated support.

5. **Base the route on purchasing needs.** The two routes include the same features and the same seat pricing, and HIPAA-readiness with a BAA is available through either one. They differ in how the plan is purchased, paid for, and managed. The minimum is 20 seats for self-serve and 50 seats for sales-assisted, and an organization that needs invoicing or a currency other than USD should contact Sales.